**How to give a Claude Managed Agents session OAuth access to Slack's MCP server in PHP**

These steps use the beta Managed Agents calls in the Anthropic PHP SDK, version 1.0.0 or later. A vault is the object that stores credentials for MCP servers.

**1. Create the vault.** Give it a readable name and, as here, metadata that records which of your application's users it belongs to. The ID that comes back has the prefix `vlt_`.

```php
$vault = $client->beta->vaults->create(
    displayName: 'Alice',
    metadata: ['external_user_id' => 'usr_abc123'],
);
```

**2. Add the credential.** Set the `auth` type to `mcp_oauth`, name the server in `mcp_server_url`, and supply the access token, its expiry timestamp and a `refresh` block.

```php
$credential = $client->beta->vaults->credentials->create(
    vaultID: $vault->id,
    displayName: "Alice's Slack",
    auth: [
        'type' => 'mcp_oauth',
        'mcp_server_url' => 'https://mcp.slack.com/mcp',
        'access_token' => 'xoxp-...',
        'expires_at' => '2026-04-15T00:00:00Z',
        'refresh' => [
            'token_endpoint' => 'https://slack.com/api/oauth.v2.access',
            'client_id' => '1234567890.0987654321',
            'scope' => 'channels:read chat:write',
            'refresh_token' => 'xoxe-1-...',
            'token_endpoint_auth' => [
                'type' => 'client_secret_post',
                'client_secret' => 'abc123...',
            ],
        ],
    ],
);
```

Five keys make up the `refresh` block: `token_endpoint`, `client_id`, `scope`, `refresh_token` and `token_endpoint_auth`. The last one is a nested array, here of type `client_secret_post` with the `client_secret` beside it.

**3. Attach the vault.** Pass `vaultIDs: [$vault->id]` to `$client->beta->sessions->create`. The agent's declaration of the MCP server stays free of authentication, because the session supplies the vault that holds a credential for that URL.

Watch the spelling as you type. PHP named arguments such as `vaultID` and `displayName` are camelCase, while every multi-word key inside the `auth` array, such as `mcp_server_url` or `access_token`, is snake_case.